**Q: Need a command: 20 workers hitting an MCP server for 30 seconds, each reconnecting after every 5 calls.**

**A:** The MCP Inspector CLI does this with session churn, where workers keep opening fresh sessions instead of holding one:

```bash
mcp-inspector --cli https://example.com/mcp --method tools/call --tool-name search \
  --tool-arg query=mcp --load --load-concurrency 20 --load-duration 30 \
  --load-churn --load-churn-calls 5
```

`--load-concurrency 20` gives you the 20 workers, and `--load-duration 30` sets the 30-second window. `--load-churn` makes each worker connect, call, disconnect and start over, while `--load-churn-calls 5` sets five calls per session in place of the default `1`. Swap in your own URL, tool name and arguments. The server must use HTTP or SSE, and `--load-connections` can't be added to this command.